**Q: We asked our Microsoft seller yesterday about legacy zero data retention for Claude in Microsoft Foundry. Was that the right person, and are we covered as of the request?**

You picked a valid contact. Requests for legacy zero data retention (Legacy ZDR) on Microsoft Foundry can go to either your Microsoft seller or your Anthropic account team.

Asking doesn't turn anything on, though. Legacy ZDR is offered only to eligible customers, and each request is subject to Anthropic's approval. The arrangement remains off for an Azure subscription until Anthropic has enabled it for that subscription, so treat your Claude calls through Foundry as having no Legacy ZDR until then. The same two contacts can tell you what the subscription's retention settings are.